Step one of replacing an Admin API key on Claude Platform is creating the new key. An Admin API key manages and reports on an organization and can't call Claude. The creation steps depend on the kind of organization: a Claude Console organization follows the steps for a Console Admin API key, and a Claude Enterprise organization follows the steps for an Enterprise Admin API key. A key that reads other organizations too is an exception, replaced through the process for keys under Centralized Management. Switching the program and deleting the old key come afterward.